`--header` does more than fill open headers when the MCP Inspector CLI connects with `--server-card`. A header that the Server Card (the remote MCP server's JSON description) doesn't declare is still sent. A header with the same name as one the card fixes replaces the fixed one, and that header's template variables are then not asked for.

```bash
mcp-inspector --cli --server-card https://example.com/mcp/server-card \
  --header "X-Api-Key: $API_KEY" --method tools/list
```